A temperature of 22.5, partly cloudy conditions and humidity of 65 appear twice in the JSON-RPC `result` below, once as an escaped string in `content` and once as an object in `structuredContent`. Under version 2026-07-28 of the Model Context Protocol (MCP), this is a valid result for a tool whose object `outputSchema` requires `temperature`, `conditions` and `humidity`, such as `get_weather_data`.

```json
{
  "resultType": "complete",
  "content": [{"type": "text", "text": "{\"temperature\": 22.5, \"conditions\": \"Partly cloudy\", \"humidity\": 65}"}],
  "structuredContent": {"temperature": 22.5, "conditions": "Partly cloudy", "humidity": 65}
}
```